**Supported models for `thinking-display-updates-2026-08-18`**

The beta `thinking-display-updates-2026-08-18` provides thinking progress updates (`display: "updates"`), the feature behind the pattern of reminding a quiet, tool-calling Claude agent to report what it is doing. These models support it, grouped by family:

- Fable: `claude-fable-5-2`, `claude-fable-5-1`, `claude-fable-5`
- Mythos: `claude-mythos-5-2`, `claude-mythos-5-1`
- Opus: `claude-opus-5-6`, `claude-opus-5-5`
- Sonnet: `claude-sonnet-5-6`, `claude-sonnet-5-5`

Anthropic's Python example of the pattern runs on `claude-opus-5-6`.